CLAUDE.md, which holds persistent context such as project conventions, is the recommended first extension for anyone new to Claude Code. The other extensions come later, each added when its specific trigger appears. Most teams adopt them in roughly this sequence: CLAUDE.md, an output style, skills, an MCP server, a code intelligence plugin, a subagent, a hook, and finally a plugin that packages the setup. The order is a common pattern rather than a fixed rule.